Kolena is a connector listed in the Claude marketplace at claude.com/marketplace/plugins/kolena-connector. Its tagline reads "Codify document workflows. Run them on everything. Act on what they find". The connector is meant for teams that carry out the same document review again and again. It lets them turn that review into a Kolena Agent, a codified form of the workflow, and do so from inside Claude.